For little more than the price of one cache read, an application can renew the lifetime of a cached prefix on the Claude API without receiving any output. It does so by resending its previous request with a byte-identical prefix, `max_tokens: 0`, no `stream` field, and the same headers as before. Dropping an `anthropic-beta` header that the original carried leads to rejection of the body's beta-gated fields. This replay is the pre-warming request, used here as a prompt cache keep-alive.